A game studio keeps most of its code on an internal git server and a few tools on github.com. Kenji, the build engineer, wants cloud coding tasks to check out and push to both, and he needs to know whose credentials are used.

Claude Code self-hosted environments (public beta on Team and Enterprise plans, off by default) run cloud sessions on the studio's own hosts through a program called a runner. The runner clones from and pushes to the git host over HTTPS or SSH, and it authenticates with credentials that Kenji's deployment provides. One option is per-session minted credentials.

The github.com repositories have an alternative route. With the Anthropic git proxy, git traffic for repositories on github.com goes through `api.anthropic.com` instead. That route concerns github.com, so the internal server is still reached from inside the studio's network with the credentials Kenji configures.